**Q: In our Claude API cost shortlist, some savings figures come from real logs and others I worked out by reading code. How do I keep readers from treating them as equally solid?**

The required table format handles this. Each row of the ranked shortlist fills four columns:

`Lever | Type (free win / tradeoff) | Savings ceiling | Data source (measured / usage logs / code estimate)`

Mark the log-backed rows as usage logs and the others as code estimate, and reserve "measured" for figures that were actually measured. State each savings ceiling only in the unit tier that its data supports. The type column tells readers whether a lever is a free win, which leaves output quality intact, or a tradeoff, which exchanges cost for intelligence.